`refuse_set` appears on the sandbox event that Claude Desktop sends to an organization's collector for SSH remote sessions. Administrators look for it to find sessions that started while `sshHostSandboxUnavailable` was set to `refuse` and that run without a confirmed sandbox. Such sessions exist because `refuse` has gaps, for example when Claude Code managed settings on the host replace the Claude Desktop policy.